**Q: I'm filling in the Source & Derivation column of an earnings-preview-beta appendix. How much detail does S&P Global's template want for a pulled revenue figure, and for something I computed, like a margin?**

For raw S&P data such as revenue, EPS, prices or market cap, the earnings-preview-beta template wants the label "S&P Capital IQ" followed by the specific MCP function call, parameters included. Writing "S&P Capital IQ" alone is never allowed. The template's example call is:

```
get_financial_line_item_from_identifiers(identifier='WMT', line_item='revenue', period_type='quarterly', period='Q3 FY2026')
```

Calculated values, such as margins, growth rates, P/E and returns, need the full formula, styled with the `formula` CSS class. Every number in that formula must be a clickable `<a class="data-ref">` link to its own appendix row.